**Q: Claude pads images, apparently. Does that offset the coordinates it returns, and which dimensions belong in my scaling math?**

Padding causes no offset. The Claude API pads every image up to a multiple of 28 pixels, and it adds those pixels only on the bottom and right, so the top-left origin stays where it was.

For scaling, divide by the resized size before padding and never by the padded size. On the standard tier (all models other than Claude 4.7 and later), a 1920x1080 screenshot is resized to 1456x819 and padded to 1456x840. A returned y of 273 converts to `273 * 1080 / 819 = 360`. Dividing by 840 would give 351, nine pixels off. Don't add the padding yourself before uploading either.